`summary.stop_reason == "compaction"` is the gate in a Python loop for on-demand compaction (Claude API beta). After each turn the loop totals input and output tokens, since the reply is sent next time too. Past a limit near the real input budget, with a turn remaining, it requests a summary using the same model and system prompt. History is overwritten only if the gate passes; otherwise it stays, and the loop asks again after the following turn. Here `response` is the latest reply and `QUESTIONS` lists the turns.

```python
conversation_tokens = response.usage.input_tokens + response.usage.output_tokens
if conversation_tokens > COMPACT_AT_TOKENS and turn < len(QUESTIONS):
    summary = client.beta.messages.create(
        model="claude-opus-5-6",
        max_tokens=16000,
        system=SYSTEM,
        betas=["compact-2026-09-04"],
        messages=history,
        compaction={"type": "summarize"},
    )
    if summary.stop_reason == "compaction":
        history = [{"role": "assistant", "content": summary.content}]
```